# How to Start Your First Conversation in the Claude Apps

**Step 1: Confirm that you are eligible.** Two conditions apply to using Claude, Anthropic's AI assistant. You must be 18 or older, and you must be in one of Anthropic's supported locations.

**Step 2: Pick a platform.** There are three ways in.

| Platform | How to get it |
|---|---|
| Web | Visit claude.ai in a web browser |
| Desktop | Download Claude Desktop for Mac or Windows from claude.ai/download |
| Mobile | Download Claude for iOS or Android |

**Step 3: Check which model will answer.** On web and desktop, look below the text input for the name of the current model. On mobile, look at the top of the screen. If you want a different one, click the name. The model selector opens, and you can switch to another available model.

**Step 4: Send a prompt.** A prompt is the message you write to Claude. Type it into the chat interface and click the submit button, which starts the conversation.

**Step 5: Look at the additional options.** The chat interface offers further options and commands. You can view them by clicking the "+" button in the lower left, or by typing "/".